**What does the Modal deploy code for a Claude Agent SDK container look like?**

Experienced with Docker, new to Modal. And what's the bare `"serve"` string I saw in the sandbox call?

**Answer:** The Claude Cookbook recipe "Hosting your agent" uses this Python pattern in `hosting/modal/modal_app.py`:

```python
app = modal.App.lookup("research-agent-hosting", create_if_missing=True)
image = modal.Image.from_dockerfile("hosting/Dockerfile", context_dir=".")
auth_token = secrets.token_urlsafe(32)
sandbox = modal.Sandbox.create(
    "serve",
    app=app,
    image=image,
    secrets=[
        modal.Secret.from_name("anthropic"),
        modal.Secret.from_dict({"AGENT_AUTH_TOKEN": auth_token}),
    ],
    volumes={"/data": sessions_volume},
    encrypted_ports=[8000],
)
print(sandbox.tunnels()[8000].url)
```

`"serve"` gets appended to the image's ENTRYPOINT, playing the role that `command:` plays in Docker Compose. The image is built from the same Dockerfile as the Docker tier. The two secrets supply your `ANTHROPIC_API_KEY` (stored in the Modal secret named `anthropic`) and a per-deploy bearer token. `sessions_volume` is the `modal.Volume` that holds sessions at `/data`, and the last line prints the public URL for port 8000.